The 10x Genomics extension in the Claude Desktop App has five common use cases:

- Setting up a Cell Ranger count analysis
- Setting up a Cell Ranger multi analysis with multiplexing
- Batch processing multiple samples
- Monitoring and downloading analysis results
- Interpreting QC metrics and results

Users request these tasks from Claude in natural language, working with a 10x Cloud Analysis account.